**Anthropic picked Cloudflare as the network provider, not us. Surely Cloudflare's usage rules are Anthropic's concern?**

They apply to you. For an MCP tunnel on Claude Platform, the research preview feature that carries Claude's requests to your private Model Context Protocol servers over Cloudflare's network, the shared responsibility model makes your organization responsible for complying with applicable third-party acceptable-use policies, and Cloudflare's is explicitly included. Your organization also answers for all content and traffic that transits the tunnel. A third related duty is adherence to Anthropic's deployment guidance for MCP tunnels when you set up and run the stack.